**Omitting `version` from `{ agent = { id = ... } }` in `predefined_agents`**

`{ agent = { id = ... } }` with no `version` picks the agent's latest version at specific moments. In the Anthropic Terraform provider, such an entry in `subagents.enabled.predefined_agents` or `workflows.enabled.predefined_agents` resolves to the latest version on its first apply. It resolves again each time its position in the list shifts, for example after you add or remove an entry above it. A new version of the agent, by itself, leaves the entry where it was.

```hcl
predefined_agents = [
  { agent = { id = anthropic_beta_agent.summarizer.id } },
]
```